# FAQ: building the user-facing side of a Claude assistant

These answers point to recipes in the Claude Cookbook at platform.claude.com/cookbook.

**I use the Claude Agent SDK and want a sidebar of past conversations. Do I have to parse transcripts?**
No. "Building a session browser" (March 2026) builds a conversation history sidebar without a transcript parser. It shows how to list, read, rename, tag, and fork the Agent SDK sessions that are stored on disk.

**How can my agent keep persistent memory?**
See "Memory & context management with Claude" (May 2025). It pairs Claude's memory tool with context editing to build agents whose memory persists.

**Can anything useful happen while the user is still composing a question?**
Yes. Speculative prompt caching warms the cache during that time. The May 2025 recipe named "Speculative prompt caching" uses the technique to reduce time-to-first-token, the wait before a response starts.

**Is there an example with spoken input and output?**
"Low latency voice assistant with ElevenLabs" (November 2025) is one. ElevenLabs provides speech-to-text and text-to-speech, and the recipe combines those with Claude to make a low-latency voice assistant.

**I want Claude to write an interface that has some character. Which recipe helps?**
"Prompting for frontend aesthetics" (October 2025) is a prompting guide aimed at distinctive, polished frontend designs that avoid generic aesthetics.

**Which of these is specific to the Claude Agent SDK?**
The session browser recipe is, because it operates on Agent SDK sessions.